**`file_upload`: target, file sources and default**

`file_upload` attaches files to a file-input element in the Claude API's browser use tool (`browser_toolset_20260801`). The element is named by a `RefTarget`, an element reference. Files come from `paths` on the filesystem of your executor (the code that runs the browser), from `document_ids` that your application has staged, or from both together. A call with neither input is invalid, since at least one is required. The member ships disabled, and it should stay that way unless a task needs it.